**Design note: a progress log for delegated work in Claude Code**

*Goal.* Record what happens when Claude Code spreads work across subagents, tasks, agent team teammates, and worktrees. The log is fed by hooks, which are handlers that Claude Code runs automatically when lifecycle events fire.

*Workers.* `SubagentStart` marks a subagent being spawned, and `SubagentStop` marks it finishing, so the pair gives the log an opening and a closing entry. For agent teams we add `TeammateIdle`, which fires when a teammate is about to go idle.

*Tasks.* `TaskCreated` fires while a task is being created through `TaskCreate`. `TaskCompleted` fires while a task is being marked as completed. Both feed the task column.

*Parallel tool calls.* We want one checkpoint per round of parallel calls, so we use `PostToolBatch`. It fires when a full batch of parallel tool calls has resolved and before the model is called again.

*Worktrees: left out on purpose.* `WorktreeCreate` fires when a worktree is being created via `--worktree`, via `isolation: "worktree"`, or for a background session. It looks like a convenient logging point, but a hook on this event replaces the default git behavior, which is more than a log should do. `WorktreeRemove` does not help by itself either, because it fires for the removal of a worktree that a `WorktreeCreate` hook created. We will revisit both events only if we decide to take over worktree creation.